The build breaks halfway through moving a chess-training site's analysis service from TypeScript to Go. The developer had translated each call by capitalizing it, and the compiler rejects the one that delivers the agent's live activity.

Claude Managed Agents (beta) handles a session's activity as session events, with three methods: one lists events, one sends them, and one streams them. Capitalizing works for the first two only, because Go names the streaming method `StreamEvents`, not `Stream`.

| Python / TypeScript | Go |
| --- | --- |
| `client.beta.sessions.events.list` | `client.Beta.Sessions.Events.List` |
| `client.beta.sessions.events.send` | `client.Beta.Sessions.Events.Send` |
| `client.beta.sessions.events.stream` | `client.Beta.Sessions.Events.StreamEvents` |

Renaming the call to `client.Beta.Sessions.Events.StreamEvents` resolves the missing-method error. The same naming applies one level down, where events of a session thread are streamed in Go with `client.Beta.Sessions.Threads.Events.StreamEvents`.